To find which shared limits apply to a model string such as `claude-opus-4-5-20251101`, list the organization's limits with the Rate Limits API in the Claude Admin API and look for the `model_group` entry that contains the string. Both model IDs and aliases are included, in a field named `models`. Groups of other types, such as a `batch` group, return `null` for that field.